Filling in a container template for a ski resort's snow-report writer, a developer guesses that the job's `id` doubles as the session's ID and uses it for both variables. They are different values at different depths.

With self-hosted Claude Managed Agents, the poller yields a `work` item, and a per-session container learns what to serve from environment variables. The work item's own ID is at the top level, while the session's ID is nested under `data`. In Python:

```python
env = {
    "ANTHROPIC_SESSION_ID": work.data.id,
    "ANTHROPIC_WORK_ID": work.id,
    "ANTHROPIC_ENVIRONMENT_ID": work.environment_id,
    "ANTHROPIC_WORK_SECRET": work.secret,
}
if "ANTHROPIC_BASE_URL" in os.environ:
    env["ANTHROPIC_BASE_URL"] = os.environ["ANTHROPIC_BASE_URL"]
```

`ANTHROPIC_BASE_URL` has no field on the work item and is passed through as it is. The secret is for this sandbox only and is never logged. `ANTHROPIC_ENVIRONMENT_KEY` is left out, because it reaches every session in the environment.